# Troubleshooting: my remote URL appears under another server name in the MCP Registry

**Symptom.** You published a remote Model Context Protocol (MCP) server to the MCP Registry, and a different publisher's listing references the same remote URL. Alternatively, your application looks up Registry records by URL and receives more than one match.

**Cause.** The Registry permits this. Being first to list a URL does not reserve it, and any publisher may reference that URL under a namespace that they control, the namespace being the leading part of the server `name`. The overlap transfers no rights. The other publisher cannot publish, edit or change the status of your listing because of the shared URL, and you gain no such permission over theirs.

**Fix for publishers.** When the URL sits on a domain you control, consider DNS authentication or HTTP authentication. These methods let the server name reflect your domain, for example `com.example/acme-analytics` alongside `https://analytics.example.com/mcp`, so users can see that the name and the URL come from the same publisher.

**Fix for consumers.** Key your records on server name and version instead of on the remote URL. Every name that matches a URL brings its own metadata, headers and template variables, so treat each match as a separate record and do not merge their configurations. Avoid concluding that one publisher owns or endorses another listing just because the URLs are identical.

**If the behavior still looks like a defect.** The MCP Registry is in preview, and breaking changes or data resets may occur before general availability. Report issues on GitHub at https://github.com/modelcontextprotocol/registry/issues.